**Q: I upgraded the Claude for Healthcare plugin and the contracts server now reports a schema change. Is there a migration to run?**

There is no migration. When a plugin upgrade changes the database schema used by the Contract Reasoning skill, its local server says so on startup and names the file to delete:

```
~/.claude/data/healthcare/documents/data.sqlite
```

Delete that file. The `parsed/` cache can stay where it is. The next time you run `/contracts`, the skill's command in Claude Code, your corpus of contracts is re-ingested automatically.